**Q: I've taught with SOAPS charts for years. My understanding is that Anthropic's `k12-lesson-differentiation` skill allows them for struggling students as long as the boxes aren't already filled in. Correct?**

A: Yes. The skill's social studies reference accepts guided annotation frames as below-level scaffolds on one condition: they come pre-structured with prompts, not pre-filled with answers. It names two examples. SOAPS stands for Source, Occasion, Audience, Purpose, Subject. HAPP stands for Historical context, Audience, Purpose, Point of view. In either frame the prompts organize the analysis of a primary source, and the student supplies the content of each answer.